A generous `max_tokens` setting on the Claude API costs nothing by itself, because billing covers the tokens generated and not the size of the cap. A small setting carries a risk. Thinking counts toward the cap, many Claude models think by default, and the response can end before any text appears. Even a one-word answer needs room left for thinking. To generate fewer tokens, lower the effort level, which usually has that result.